**Q: The customer finally answered my RFQ questions and I've long since closed that chat. A coworker says I can paste the reply into a fresh chat and Claude for Manufacturing will carry on. Really?**

Your coworker is right. Under the `customer-inquiry-intake` skill, an answer pasted into a new chat with nothing attached is enough to resume.

In the ingest step, before building a form, Claude is told to look for the RFQ reference (or the customer and part) under `## Open inquiries` on the Open work page. If the inquiry is there, Claude resumes that form at its `paused_at_step` instead of starting a new one, and the reply's first line says so, as in: "Picking up EH-RFQ-0912 from your Open work page, paused at step 5."